**Design note: a web research agent on Claude Opus 4.8**

*Model choice.* The agent answers research questions over many steps using web search tools. Claude Opus 4.8 suits this design because long-horizon agentic work and knowledge work are among its particular strengths, alongside vision and memory tasks. The team's current prompts were written for Claude Opus 4.7, and Claude Opus 4.8 performs well on such prompts unchanged, so they serve as the starting point.

*Tool behavior.* Claude Opus 4.8 leans toward reasoning over calling tools, a tendency that yields better results in most cases. This product wants more searching, and two levers are available.

The first is the Claude API effort parameter, which trades intelligence against token spend. Higher effort increases tool usage on Claude Opus 4.8, especially in knowledge work, and `high` or `xhigh` show substantially more tool use in agentic search and coding. The agent starts at `xhigh`, the best setting for most agentic use cases.

The second is the prompt. It can state explicitly when and how the model should use its tools. If testing shows Claude Opus 4.8 skipping the web search tools, the team will add a clear description of why and how to use them.

*Output budget.* At `xhigh`, as at `max`, Claude Opus 4.8 needs a large max output token budget to think and act across tool calls and any subagents it spawns. The initial value is 64k tokens, to be tuned after testing.